**Design note: skills and plugins under CMEK on Claude Enterprise**

*Context.* Our Claude Enterprise organization uses a customer-managed encryption key (CMEK), so covered data is encrypted with our key. This note records where skill and plugin data lands.

*Under our key.* Chat content is covered, skills and plugins included, along with chat and project attachments. That holds for chats in the unified Claude experience (chat and Cowork together) on the web, in Claude Desktop and in the mobile apps, and backups and snapshots inherit the key. In the Plugins API, every plugin version has its display name, description, version number, release notes, files and component list (skills and commands, for example) encrypted with our key. Security posture attestations are split: comments use our key, and the remainder of each attestation does not.

*Under Anthropic's key.* Two items appear if an owner turns on skills from connectors. Anthropic caches each connector's skill list, which holds each skill's frontmatter, such as name and description, plus the paths, sizes and hashes of its files. When a user selects **Always allow** to let Claude load such a skill, Anthropic saves the choice with the connector's ID and the skill's name and version.

*Operational effects.* Security scanning for skills and plugins can't be enabled, so installs go through unscanned. Admin analytics for skills and connectors omit chat usage, including unified-experience chat. They hide custom connector names and show a placeholder for custom skill and custom plugin names. Both the claude.ai analytics dashboard and the Claude Enterprise Analytics API behave this way.